The central rule of `adapt-prior-model.md`, a reference file in the Claude for Manufacturing plugin, is that the prior model (the existing CAD model a run starts from) is never overwritten. It is not saved over, not edited in place and saved, and not "updated to the new revision." An accidental edit cannot be undone by re-running anything, since the input that the next run needs would already be gone. The file tells Claude to decline a request for an in-place edit in one line and to offer the new-document route, which takes one extra call.